**Which Terraform variable controls expiry for transcripts versus review files in an EFS bucket?**

Three lifecycle rules in Claude Platform's Enterprise Frontier Safeguards (EFS) S3 setup share two variables:

| Rule | Prefix | Current | Noncurrent |
|---|---|---|---|
| `anthropic-efs-review-expiry` | `review-` | `review_expiry_days` | `review_expiry_days` |
| `anthropic-efs-transcripts-expiry` | `transcripts/` | `transcripts_expiry_days` | 3 days |
| `anthropic-efs-review-summaries-expiry` | `review-summaries/` | `transcripts_expiry_days` | 3 days |

A file in `review-summaries/` matches both the `review-` rule and its own rule, so it expires at whichever limit is shorter. With the defaults of 28 and 2555 days, a summary lasts 28 days.